**Defining the payload type**

An engineer at an auto-parts lookup service is writing a typed model for the reply that their tooling sends Anthropic after reviewing flagged messages. Which attributes should be optional?

The reply is a respond request in the Safety Cases API, which is in beta and part of the Compliance API on Claude Platform. A Safety Case is Anthropic's notice listing flagged messages, and the request that answers it has three fields:

| Field | Required? |
| --- | --- |
| `determination` | Always: `violation` or `no_violation`, for the case as a whole |
| `policy_categories` | Only with `violation`, as one to four confirmed categories |
| `verdicts` | Never; it judges messages separately |

So the model needs one mandatory attribute, one conditional check, and one optional list. With `no_violation`, `policy_categories` is omitted or empty. Validate before sending, since a response closes the Safety Case and can't be changed.